Two consultants compare notes: Claude recalls one person's working style from his first week, while the other, at a different company, still re-explains hers in every chat. Both use Claude Team plans.

The difference can come from when each organization was created. In Team and Enterprise organizations created on or after October 31, 2026 (Pacific Time), memory starts on for each member, unless that member turned it off before with the same account, and members can turn it off at any time. In older organizations it stays off until each member turns it on. For an organization upgraded from another plan, the original creation date counts, not the upgrade date. Memory doesn't start on in HIPAA-enabled organizations, organizations on Claude's government platforms, or Claude for Teachers organizations. Each consultant can check the setting in Settings > Your Claude.